Code that looks for `color` or `gridRows` on the `context_usage` object of a TypeScript Agent SDK assistant message won't find them. Display fields of that kind are what separate `SDKControlGetContextUsageResponse` from the `/context` payload. The object on the assistant message is limited to the data required for rendering the usage breakdown, and its type is `SDKContextUsage`, which Agent SDK v0.3.232 and later export.